**Finding the full size of a paginated `Grep` search (TypeScript Agent SDK)**

Pagination can leave a `Grep` result showing only part of what was found, so the TypeScript Agent SDK reports the unpaginated size separately. A search in `content` mode gets a line total on Claude Code v2.1.210 or later. A search in `files_with_matches` mode gets a result total starting with v2.1.208. In `GrepOutput`, the first is `totalLines` and the second is `totalFiles`.

```typescript
function fullSize(output: { mode?: string; totalFiles?: number; totalLines?: number }) {
  return output.mode === "content" ? output.totalLines : output.totalFiles;
}
```